A pest control operator has a trade group's member list from some time ago and hopes it can be turned straight into a call sheet. He hasn't checked whether all those businesses are still open.

Directories go stale, and the lead-finder skill in Anthropic's Small Business plugin names taking an association roster at face value as a mistake. It tells Claude to confirm that each company still exists and still looks active before it goes on the prospect list.

The skill ties this to how owners behave. After three bounced calls in a row, an owner abandons the list, regardless of how good rows 4 through 47 are. The check is quick, and it protects the first ten rows, which the skill describes as "the only ones that get a chance to earn trust."